tinyfish-browser, one of the components in the TinyFish plugin for Claude, creates a remote stealth Chrome session with TinyFish and controls it over CDP, the Chrome DevTools Protocol. It is meant for tasks that need programmatic browser control from code. Examples include writing or running scripts in Playwright, Puppeteer or Selenium.